**Which file-listing code was affected by Python SDK 1.2.0**

A loop that iterates the beta file list for auto-pagination worked the same after the Anthropic Python SDK's 2026-08-27 release, version 1.2.0. Manual paging changed. `has_more`, `first_id` and `last_id` gave way to `next_page`, while `data` remained, and the arguments `before_id=` and `after_id=` gave way to `page=` and `ids=`. The return types `SyncPage` and `AsyncPage` were replaced by `SyncPageCursor[BetaFileMetadata]` and `AsyncPageCursor[BetaFileMetadata]`. The method is `client.beta.files.list()`.

```python
for file in client.beta.files.list():  # auto-pagination, unchanged
    print(file)
```